`/ask` is a command in the Diversion plugin for Claude Code. It investigates the AI conversations behind commits, files or features. The work is done by a sub-agent, which blames files, walks the commit log and fetches the linked Claude Code transcripts for any commits that it discovers along the way.

```
/ask
```